**Q: I heard you can turn `/security-review` into a stricter gate with a hook, but that Anthropic doesn't do so itself. Did I get that right?**

You did. Anthropic Deputy CISO Jason Clinton wrote on July 21, 2026 that some Anthropic customers integrate `/security-review`, the generally available command based on his team's internal review workflow, with a `PreToolUse` hook. Doing so makes the review step a harder gate. Clinton calls that approach "also effective." His own team chose differently and placed its hard code review gate at the test/CI (continuous integration) stage of the software development lifecycle instead.